**Questions and answers on Claude Code token use**

The answers summarize Lydia Hallie's article "Maximizing the value of your Claude Code sessions," published August 14, 2026.

**Why does a single coding task have a price now?**
Editors and similar tools were free or flat-fee, so the number of tasks finished made no difference. An agentic tool like Claude Code spends tokens on each task, and an identical fix can cost more or less. A session that greps the repo and opens a dozen files uses more tokens than one that reads the two relevant files, and the model has to consider files it never needed.

**Why is the input so much larger than the output?**
After each tool call, Claude Code appends the result and sends the entire conversation again. Tens of thousands of tokens in and a few hundred out is typical for a turn. The history is charged as cache reads, new material at full input price and the response at the output price.

**Does this matter on a subscription?**
Yes. Subscribers do not see these prices directly, but the same requests draw down their limits.

**How can old or unneeded context be kept out?**
Run `/clear` between tasks, which stops irrelevant earlier context from going back to the model. Run `/context` once in a fresh session to view what is loaded, such as `CLAUDE.md` and MCP tool definitions, and cut what is unnecessary.

**What controls thinking tokens?**
The `/effort` level sets how much the model thinks per turn, and thinking accounts for many of a session's output tokens. Starting with `MAX_THINKING_TOKENS=0 claude` disables thinking for that session, except on Fable 5, and is the step below `/effort low`.